**Porting guide: turning a personal Python script into an Agent Skill utility**

A script written for its author's own terminal usually needs work before it goes into an Agent Skill, the package of instructions and files that Claude loads for a task. The port is worth doing even when Claude could write equivalent code on demand. Pre-made scripts are more reliable than generated code, behave consistently from one use to the next, skip the wait for code generation and save tokens because the code stays out of context.

**1. Replace crashes with handling.** A line like `return open(path).read()` simply fails and hands the problem to Claude. The "solve, don't defer" principle has the script deal with the error:

```python
def process_file(path):
    """Process a file, creating it if it doesn't exist."""
    try:
        with open(path) as f:
            return f.read()
    except FileNotFoundError:
        print(f"File {path} not found, creating default")
        with open(path, "w") as f:
            f.write("")
        return ""
    except PermissionError:
        print(f"Cannot access {path}, using default")
        return ""
```

A missing file is created empty and an inaccessible one yields a default. Each branch reports what happened and returns `""`.

**2. Explain every number.** `TIMEOUT = 47` and `RETRIES = 5` are "voodoo constants" (Ousterhout's law). If the author cannot say what value is right, how would Claude work it out?

```python
# HTTP requests typically complete within 30 seconds
# Longer timeout accounts for slow connections
REQUEST_TIMEOUT = 30

# Three retries balances reliability versus speed
# Most intermittent failures resolve by the second retry
MAX_RETRIES = 3
```

**3. List the script in the instructions.** Anthropic's example "Utility scripts" section gives each script a bolded name, a brief purpose and a bash command. `validate_boxes.py` ("Check for overlapping bounding boxes") appears with `python scripts/validate_boxes.py fields.json`. The entry for `python scripts/analyze_form.py input.pdf > fields.json` adds the output format, JSON keyed by field name with `type`, `x` and `y`.